**Line by line: the Python snippet that stops a self-hosted session**

This short program ends one session on a self-hosted Claude Managed Agents worker (beta, header `managed-agents-2026-04-01`), using the Python SDK.

```python
import os

import anthropic

client = anthropic.Anthropic()

work = client.beta.environments.work.stop(
    os.environ["ANTHROPIC_WORK_ID"],
    environment_id=os.environ["ANTHROPIC_ENVIRONMENT_ID"],
)
print(work.state)
```

**`client = anthropic.Anthropic()`** creates the client. Where the program runs matters here. The stop endpoint, like the queue statistics endpoint, accepts the organization API key or the environment key. Use the organization API key, and run the program from operations tooling that sits outside the worker host. If `ANTHROPIC_API_KEY` is set on the worker host, an organization-scoped credential becomes exposed to the agent's tool calls.

**`os.environ["ANTHROPIC_WORK_ID"]`** is the positional argument and names the work item to stop. Your tooling does not receive this variable automatically, so set it before running. The ID comes from the List Work Items endpoint, which has its own credential rule: it refuses the organization API key and requires `Authorization: Bearer $ANTHROPIC_ENVIRONMENT_KEY`.

**`environment_id=...`** is passed by keyword and identifies the environment. The two IDs correspond to the placeholders in `POST /v1/environments/{environment_id}/work/{work_id}/stop`.

**`print(work.state)`** shows the state of the returned work item. No force option was passed, so this is a graceful stop and the item moves to `stopping`. Three things then happen on the worker's side before the state becomes `stopped`: it detects the request when its next lease heartbeat comes around, it cancels whatever tool calls the session has in flight, and it confirms that the shutdown is done.